A game studio's localization agent runs on Google Cloud, and a sister studio wants a copy on Microsoft Foundry. The developer wants Claude to see how many tokens remain for a translation job and finish cleanly, using the same model in both places.

Task budgets give Claude that countdown across a full agentic loop. They are advisory and in beta on the Messages API, set through `output_config.task_budget` with the header `task-budgets-2026-03-13`. Claude Models on Google Cloud (Anthropic managed), Claude Models on Google Cloud (Google managed) and Microsoft Foundry (hosted on Anthropic) share one list of supported models:

- Claude Fable 5.2, Claude Fable 5.1 and Claude Fable 5
- Claude Mythos 5.2, Claude Mythos 5.1 and Claude Mythos 5
- Claude Opus 5.6, Claude Opus 5.5, Claude Opus 5, Claude Opus 4.8 and Claude Opus 4.7
- Claude Sonnet 5.6 and Claude Sonnet 5.5
- Claude Haiku 5.5

Microsoft Foundry (hosted on Azure) has a shorter list.